**Refresh call sat for 15 seconds, then raised**

*Our vault was down. `refresh_connection()` stalled and threw. Once the vault is back, do I just refresh that Linked billing customer again?*

No. The refresh itself succeeded, and a failed write is never a reason to repeat it. The Python sample for Linked billing (Claude Platform OAuth, in beta) retries only `save_tokens()`, your secret-store write, five times while still holding the connection's lock. Its backoff sleeps of 1, 2, 4 and 8 seconds explain the stall. When every attempt fails, the `RefreshOnHoldError` carries the unsaved tokens in `new_tokens`, which is None for all other causes. Store those:

```python
try:
    refresh_connection(connection_id)
except RefreshOnHoldError as error:
    if error.new_tokens is None:
        raise
    save_tokens(connection_id, error.new_tokens)
```

Sending the old refresh token again can end the customer's link.